**One big skill or several small ones for Claude?**

I've got workflows for weekly reports, slide decks, and budget spreadsheets. My instinct from years of scripting is to bundle them into a single do-everything package so there's less to manage.

Split them up. The best practice for custom skills in Claude is to organize by purpose, creating separate skills for different purposes rather than a single skill that's meant to do everything. In your case that means three skills: one for reports, one for decks, and one for budgets.

Give each its own specific description, since the description tells Claude when to invoke a skill. You can toggle each one on or off individually in Customize > Skills.